**Q: In the teacher plan from Anthropic's `k12-lesson-differentiation` skill, listing "P1, P2, P3" for each tier should be enough to pass the alignment check, shouldn't it?**

It isn't enough. The tier-to-plan direction of check O6 (artifact alignment) requires each printed task to appear in that tier's **Worksheet tasks** line with its scaffold named, as in "P1 (tape diagram + sentence support)" instead of a bare "P1". The list has to cover every problem, the extension and each of its printed sub-parts, anything printed on one tier only, the exit ticket, "If you finish early," and "Reflect." The check fails when a worksheet prints a task the plan never names. It also fails when the plan names a scaffold the worksheet does not print, or a task or organizer no tier document prints.